Leila maintains a Claude Code plugin for her data team. Two helper plugins pair well with it, and she wants them to arrive when people install hers. Some teammates won't need the helpers and should be able to turn them off or remove them separately.

Claude Code 2.1.331 added `optionalDependencies` to plugin manifests for this purpose. Leila lists the helpers under `optionalDependencies` in her plugin's manifest. They then install with the plugin that lists them, and each can be disabled or uninstalled on its own.

Her teammates can also see what was added. The same release improved the plugin auto-update notice: it names plugins it newly installs as dependencies, separately from the plugins it updated.